**Signature check passes, handler returns 204, but my `case "session.status_idle"` branch never runs. Python, Managed Agents webhooks. Why?**

You're matching a name from the wrong namespace. `session.status_idle` is an event type on the SSE (server-sent events) stream, while the webhook `data.type` value is `session.status_idled`. Managed Agents keeps the two sets of names separate, and they look similar enough to confuse: the stream has `span.outcome_evaluation_end`, and webhooks have `session.outcome_evaluation_ended`. Never reuse SSE constants in a webhook handler. With the Python SDK and Flask:

```python
event = client.beta.webhooks.unwrap(
    request.get_data(as_text=True),
    headers=dict(request.headers),
)
data = event.data
match data.type:
    case "session.status_idled":  # webhook name, not the SSE name
        session = client.beta.sessions.retrieve(data.session_id)
```